The Common Room watchlist skill ends its report with a "No change" line counting the accounts and champions that showed nothing in the window. Each of the skill's queries fetches at most 50 rows, and when any query hit that cap the line is omitted, because the count can't be worked out then. The template line reads:

```
**No change:** [N] accounts, [N] champions (omit when any query hit the 50-row cap; the count can't be worked out then)
```